At a hotel, either the night manager's phone app or the front-desk terminal can approve a free room upgrade proposed by an agent. Staff want the terminal's dialog to close once the manager has tapped yes.

The TypeScript reference custom tool loop for Claude Managed Agents behaves this way. A tool call paused for approval is answered with a `user.tool_confirmation` event whose `result` is `"allow"` or `"deny"`. The loop treats the first processed confirmation for the call as the decision, whether a different client sent it or an earlier run of the same process did. An allow ends a prompt that is still open.

Because the sender doesn't matter, a script could approve its own call. Keep API keys, Claude API access tokens and self-hosted worker cloud credentials away from scripts. Failing that, record the user's answer before sending it, and run an `ask` call only if that record allows it.